An advisor who builds his own client portfolios wishes he could examine them with the kind of analysis that large institutions use. He wonders whether any provider is trying to put that within reach of people like him.

BlackRock says it is. In a statement on Anthropic's Claude for Financial Advisors page, BlackRock called its work with Anthropic "an important step in our broader effort" to bring its portfolio intelligence and asset allocation expertise to more advisors. The stated method is making BlackRock's institutional-quality portfolio analytics more accessible.

BlackRock gave its reason as well: advisors face increasingly complex client needs and an accelerating pace of change across markets and technology. By BlackRock's account, the aim is to help advisors scale their business, build better portfolios and spend more time focused on client relationships.